**Q: My understanding is that HD in the Zoom web SDK depends on SharedArrayBuffer, so testing for that should tell me whether HD features are available. Is that the approach?**

A: Yes. That is the check shown for the Zoom Meeting SDK for Web in the browser-support reference of the Zoom plugin for Claude (anthropics/knowledge-work-plugins):

```javascript
// Check SharedArrayBuffer for HD features
const hasHD = typeof SharedArrayBuffer === 'function';
```

`hasHD` is true when `SharedArrayBuffer` exists as a function on the page. The reference's feature matrix marks sending 720p video and 1080p for webinar attendees as requiring SharedArrayBuffer, and it says that COOP/COEP headers must be enabled for it.